`GetSkill` is the IAM action on Claude Platform on AWS (prefix `aws-external-anthropic`) for reading a skill and its versions. It authorizes four routes:

- `GET /v1/skills/{id}`
- `GET /v1/skills/{id}/versions`
- `GET /v1/skills/{id}/versions/{version}`
- `GET /v1/skills/{id}/versions/{version}/content`

Three sibling actions handle other skill routes. `CreateSkill` authorizes `POST /v1/skills`, `ListSkills` authorizes `GET /v1/skills`, and `DeleteSkill` authorizes `DELETE /v1/skills/{id}`.